Every Friday, an operations coordinator at a furniture importer spends an hour copying transcript passages from one browser tab and pasting them into a chat with Claude in another. He wants that chore to end.

Connecting Wispr Flow to Claude addresses it. With the connection in place, Claude works directly with what the user captures in Wispr Flow, which the marketplace listing names as five kinds of material: recorded meetings, transcripts, scratchpad notes, calendar events and action items. According to the listing, this takes "No copy-pasting, no switching tabs. Just ask."

So the coordinator connects his Wispr Flow account through the Wispr Flow listing in the Claude marketplace, then asks Claude about a supplier call or a note in the conversation itself. He no longer has to carry the transcript into the chat by hand.